**Q: Our React Native app needs some users to host Zoom meetings and others just to join them. Do the two paths need different inputs?**

They do. The `zoom-meeting-sdk-react-native` skill in the partner-built Zoom plugin (anthropics/knowledge-work-plugins) documents two patterns for the Zoom Meeting SDK for React Native.

Joining a meeting uses a JWT (JSON Web Token), a `meetingNumber` and a password. Starting a meeting as the host is ZAK-based: the ZAK is the token that you pass as `zoomAccessToken`, and the skill's critical notes say to pass it for the host start flow. The wrapper's matching methods are `joinMeeting(config)` and `startMeeting(config)`. Each pattern has an example document, `examples/join-meeting-pattern.md` and `examples/start-meeting-pattern.md`, and `concepts/auth-and-token-model.md` covers auth and tokens.